A product manager watches a demo in which a typed question pulls up the right part of a long report. He has to explain to his team how the match was made and assumes the tool was hunting for shared words.

The demo uses a vector database, as in the retrieval-augmented generation (RAG) lesson of the Claude Academy course "Claude with Google Cloud's Vertex AI". The question is first converted into an embedding, a vector of numbers capturing its meaning. The database then finds the stored vectors that are "closest" to it in the high-dimensional embedding space.

The course illustrates this with short vectors: a query vector of 0.1, 0.89 goes to the database, which returns the closest stored vector, 0.295, 0.955. In the course's Python implementation, the custom `VectorIndex` class calculates distance using cosine similarity and returns the text stored with each matching vector.